A test suite for a recipe-scaling agent makes a throwaway setup for its sessions on every run and removes it afterward. The cleanup step, written with a generic HTTP client, asserts that the status code is 200, and it reports failure on every removal.

The assertion is at fault. In Claude Managed Agents (beta), these setups are environments, and the DeleteEnvironment operation returns HTTP 204:

```
DELETE /v1/environments/{environment_id}
anthropic-beta: managed-agents-2026-04-01
```

The cleanup check should treat 204 as the expected response. Like other requests to the API, this one also needs an `anthropic-version` header and an API key. With an SDK the call is `client.beta.environments.delete` in Python and TypeScript or `client.Beta.Environments.Delete` in Go, and the beta header is added automatically. Deleting is a separate operation from archiving, which has its own path, `POST /v1/environments/{environment_id}/archive`.